**How would I even notice if my resumed reviewer forgot the last run and silently started over?**

The Claude Cookbook recipe "Build a scheduled repository reviewer" makes that checkable with two fields in the follow-up review's JSON reply: `previous_review_id` and `previous_finding_ids`. Together they carry the continuity assertion. If the Claude Agent SDK session carried the earlier review forward, they come back holding the first run's review id and its finding ids. If the reviewer started over, the fields show it, and you learn about it from that run's log line.